A formulation scientist suspects that the way a drug is prepared affects how well it works, but the evidence is spread over many separate study reports, each laid out differently. Comparing them side by side has never been practical.

Anthropic's case study on Benchling uses this very question to show what standardized data allows. Benchling, an R&D platform for biotech, offers assistants powered by Claude, including Data Entry Assistant, which converts study reports and instrument files into structured, searchable records. According to the case study, when information is automatically organized in standardized formats, researchers can investigate relationships that were previously hidden in disconnected documents, such as the exact correlation between drug formulation and effectiveness across multiple studies. Co-founder Ashu Singhal put the reason this way: "So much of science is about answering questions off of data."